**Walkthrough: one stalled session, answered by hand and then from Python**

Priya is testing a coding agent on Claude Managed Agents (beta). She configured `bash` with `always_ask`, the permission policy that holds each call for approval. The agent asks to install dependencies, and the stream shows an `agent.tool_use` event with `name` set to `"bash"`, an `input` holding the command `pip install -r requirements.txt`, `"evaluated_permission": "ask"`, `"evaluation": {"type": "always_ask"}`, a `processed_at` timestamp, and an `id` beginning with `sevt_`.

Her session does not use async tools and has no other work, so a `session.status_idle` event follows. Its `stop_reason.type` reads `requires_action`, and `stop_reason.event_ids` contains the `bash` event's ID. Had a custom tool call been waiting for its result, that ID would be listed there too.

The first time, Priya answers from her terminal with `ant beta:sessions connect`. The CLI shows her the waiting call, she allows it, and it sends the `user.tool_confirmation` event for her.

Later she scripts the answers with the Python SDK, using IDs from `stop_reason.event_ids` whose outcome is `ask`:

```python
client.beta.sessions.events.send(
    "sesn_011CZkZAtmR3yMPDzynEDxu7",
    events=[
        {
            "type": "user.tool_confirmation",
            "tool_use_id": "sevt_011CZkZbMpR8aS3Wtv5Yq2Ln",
            "result": "allow",
        },
    ],
)

client.beta.sessions.events.send(
    "sesn_011CZkZAtmR3yMPDzynEDxu7",
    events=[
        {
            "type": "user.tool_confirmation",
            "tool_use_id": "sevt_011CZkZcNqT9bT4Xuw6Zr3Mo",
            "result": "deny",
            "deny_message": "Do not create issues in the production project. Use the staging project.",
        },
    ],
)
```

The first request approves a call. The second refuses a different one and tells the agent where to work instead.